Fifteen seconds into her opening question, with a workshop audience watching, Chidinma sees nothing on the screen. She presses Ctrl-C, restarts, and faces the same silence again.

The wait is normal for the Python client from the Model Context Protocol (MCP) "Build an MCP client" tutorial, which uses Python MCP SDK 2.4.0 or higher and the model `claude-haiku-5-5`. The first response might take up to 30 seconds to return. During that time the server initializes, Claude processes the query, and tools are executed. The process should not be interrupted in this initial waiting period, and Ctrl-C stops this client at once.

Subsequent responses are typically faster. For the next workshop, Chidinma sends one question before people arrive, waits for the answer, and leaves the session open for the demonstration.